**Q: We already have years of order history in our database. Does a Claude Managed Agent really have to relearn all of that by chatting with each customer?**

It doesn't. A memory store in Claude Managed Agents is a set of files that the agent sees as a directory under `/mnt/memory/`, and your application has full read and write access to the same files through the REST API. You can seed the store with what you already know, such as account profile data or purchase history, so the agent starts informed.

Timing matters: in a real application, run the seeding step before any sessions are created. In the Anthropic Python SDK, the call that writes a file is `client.beta.memory_stores.memories.create(...)`. Memory stores are part of the Claude Managed Agents public beta, so the API may change before general availability.